**Will garbled arguments ever reach my tool function?**

*I'm nervous. With the Claude API's Python tool runner streaming, if the tool's JSON arguments can't be parsed, does my function get called with junk, or does something blow up?*

Your function is never called on unparseable input. The beta Python tool runner (`client.beta.messages.tool_runner(...)` with `stream=True`) skips the call, and a `ValueError` comes out while you iterate that turn's stream. A handler inside the tool body would therefore never see it. Put the guard around the whole `for ... in runner` loop:

```python
try:
    for stream in runner:
        for event in stream:
            print(event.type)
except ValueError:
    ...  # start a new runner from history you mirrored
```

Recovery means building a new runner from a message history you kept while iterating, since a consumed runner cannot be iterated again.